**I've got my Zoom renderer created and I know whose camera I want. What makes the frames start coming?**

Subscribe to that user's video stream. In the Windows raw video capture guide of the partner-built Zoom plugin, kept in Anthropic's knowledge-work-plugins repository, the call is made on `videoHelper`, the `IZoomSDKVideoSource*` obtained from `createRenderer()`:

```cpp
err = videoHelper->subscribe(userId, RAW_DATA_TYPE_VIDEO);
if (err != SDKERR_SUCCESS) {
    std::cerr << "[VIDEO] Subscribe failed: " << err << std::endl;
    return;
}
```

Any result other than `SDKERR_SUCCESS` is treated as a failure. Once the subscription succeeds, the Zoom Windows Meeting SDK delivers frames asynchronously to `onRawDataFrameReceived()` in your renderer delegate, the class derived from `IZoomSDKRendererDelegate`. The guide also says to set the resolution before you subscribe.